**Product anchors in Seedance 2.0 R2V**

Product anchors are raw product photos passed to Seedance 2.0 R2V (reference-to-video) as extra references, such as `@Image2` and `@Image3`, next to the image that sets the action. According to the QuickDesign skill, these anchors don't dominate the action. Seedance 2.0 treats them as identity locks for the prop, keeping the item recognizable while the scene moves. The skill compares this to `audio_urls`, which provide voice continuity, and describes it as the same pattern applied to visual identity.